**Worked example: getting the revenue line right**

This example follows two revenue mistakes described in the gotchas file of the report-builder skill, part of Anthropic's Small Business plugin.

*Step 1: choose where revenue comes from.* An owner has QuickBooks, Shopify and Stripe connected. A Shopify order that settles through Stripe and is recorded in QuickBooks exists in all three systems, so adding revenue across connected systems inflates it, sometimes by double. In the file's illustration, summing the three gives USD 129,000 when actual revenue was USD 43,000. The skill's rule of thumb is that the books supply revenue when they are connected, payment processors supply fees and timing, and storefronts supply product-level splits. Claude picks one system and names it in the report:

```
Revenue — USD 43,000 (source: QuickBooks; Shopify and Stripe used for
          fulfillment and fee detail only)
```

*Step 2: compare like periods.* A separate illustration concerns a sales report run on July 27. Setting month-to-date sales, meaning sales from the start of the month to the report date, against all of June produces this line:

```
Sales — USD 21,400, down 19% vs. June
```

June was complete and July is not, so the drop is false, and the owner reads it as a crisis. The file says owners have made staffing decisions off this mistake. The honest version states the cutoff day and measures June through that same day:

```
Sales — USD 21,400 month-to-date through Jul 27
        (June through the 27th: USD 19,800, up 8%)
```

The data is unchanged, yet a 19% decline has become an 8% increase.